An exception that reopens a blocked host in Claude Tag may be hiding in a wildcard such as `*.example.com` or `*`, in a Bundle credential, or in a channel's environment, which governs some traffic outside the allow and block rules. It may also sit in a Bundle invisible to the Claude Tag API, the beta interface restricted to Claude Enterprise organizations. That unreadable one is the channel's own Bundle, and claude.ai is where to inspect it. Going through all Bundles' allow entries and credentials, plus these two per-channel places, is how to keep a host blocked everywhere.